Before starting an agent that has to roam sites nobody could list in advance, a Claude Managed Agents (beta) developer can work through a short set of checks. Are secrets and sensitive files absent from the sandbox? Does the agent hold only the credentials this task needs? Would the `bash` tool be better set to the `always_ask` or `auto` permission policy? Will someone watch the session's events? The first two are the basic precautions and the last two are options to consider. All four apply to a cloud environment whose networking is `unrestricted`.